**`setModel()` with no argument**

`setModel()` (TypeScript) and `set_model()` (Python) switch the model of a Claude Agent SDK session that was started with streaming input. Omitting the argument selects Claude Code's default model, not the model you passed in the options. A switch can also affect the session's mode: if the session is in auto mode and auto mode doesn't support the new model, the session changes to `default` mode.

```typescript
// session is the object returned by query(), started with model: "claude-sonnet-5"
await session.setModel(); // uses Claude Code's default model
```